# Review comments on two draft issuer registrations

These comments cover draft `jwks` settings for Workload Identity Federation issuers on Claude Platform. The `jwks` field tells Anthropic where to find the public keys (the JWKS) that verify an identity provider's JWTs.

**Draft 1**

```json
{ "type": "discovery", "url": "https://keys.example.com/jwks.json" }
```

The `url` field belongs to `explicit_url`, not to `discovery`. Each mode has its own companion field, and they are mutually exclusive: an optional `discovery_base` for `discovery`, `url` for `explicit_url`, and `keys` for `inline`. This provider's discovery document is internal-only while its JWKS is public, so change the type:

```json
{ "type": "explicit_url", "url": "https://keys.example.com/jwks.json" }
```

With this setting Anthropic never connects to `issuer_url`, which is only compared as a string with the token's `iss` claim. If the JWKS host serves TLS from a private CA, the optional `ca_cert_pem` string is accepted in this mode, as it is in `discovery`.

The draft also registers `issuer_url` as `https://idp.example.com/`, while sample tokens carry `https://idp.example.com`. The two values have to be identical byte for byte, so the trailing slash alone fails verification. A different scheme or port would fail too.

**Draft 2**

```json
{ "type": "inline", "keys": { "keys": [...] } }
```

The whole JWKS document was pasted in. Supply only the inner array of JWK objects:

```json
{ "type": "inline", "keys": [...] }
```

Please also name an owner for these keys. Inline keys do not refresh, so each rotation at the identity provider needs a matching update to the issuer configuration, or every exchange fails signature verification.